Darnell inherited a nightly script that calls Claude Code without anyone at the keyboard. A comment above the command credits an old blog post about "headless mode", and the command itself uses the `-p` flag. He notices that current material uses a different name and wonders if the feature was removed and the script needs a rewrite.

It does not. Headless mode is the older name for what Claude Code now calls non-interactive mode. Only the label changed: the flag is still `-p`, and the behavior is the same as it was under the old name.

Darnell can leave `claude -p` in the script exactly as it stands. The useful edit is to the comment, replacing "headless mode" with "non-interactive mode", which is also the term to search for in the Claude Code docs.